An architect is writing up how his team's Claude Code sessions reach internal tools. The sessions run on the company's runners and go through a proxy on a company machine, so his draft says that request data stays entirely inside the network.

That sentence needs correcting. The self-hosted Agent Proxy, in public beta and dependent on Claude Tag, does run in the company's network, but some data from sessions' requests reaches Anthropic. One example is the check: after decrypting a request, the proxy sends Anthropic a check that describes it, and Anthropic answers what the proxy should do. The proxy also forwards sessions' Anthropic API calls to Anthropic.

An accurate write-up says that allowed requests are forwarded to their hosts from the company's network, and that Anthropic receives some request data along the way. An installed request hook can block or answer a request before the check step.